Owen demos an agent from his laptop on a train. Halfway through a long turn the wifi drops and the live output stops. On another day a redeploy restarts his script mid-run, with the same result.

His script follows a Claude Managed Agents session (one agent run) with `client.beta.sessions.events.stream` in the Python SDK, which holds a server-sent events (SSE) connection open. That brings limits. The client process has to stay alive for the whole turn, and it can't pause and resume across gaps. A network blip at the wrong moment can drop it mid-stream, with no clean way to recover where it left off.

For conditions like these, Owen switches to polling with `client.beta.sessions.events.list(session.id)`, which is stateless and survives process restarts. He gives up live progress and sees new events only at each poll.